**How can I tell if Claude Code put me in the classic renderer because of a crash?**

Type `/tui` on its own, with no argument. The command prints which renderer is active, and as long as a failed fullscreen start is the reason you're in the classic renderer, the `Current renderer` line states that.

```text
/tui
```

A failed start is a session in fullscreen rendering (a research preview) that crashed before starting successfully, which requires drawing the first frame and then either staying up for 10 seconds or being ended with `/exit`, Ctrl+C, or Ctrl+D. The check is especially useful after two failed starts, because Claude Code then remains in the classic renderer and stops printing a startup message in later sessions.